**Can I track the Claude Code quality surveys in our telemetry, like how many get shown versus answered?**

You can, through the OpenTelemetry event `claude_code.feedback_survey` (`event.name` is `"feedback_survey"`). Claude Code logs it when a session quality survey is shown or answered.

The `event_type` attribute names the step in the survey's lifecycle. Example values are `"appeared"`, `"responded"`, and `"transcript_prompt_appeared"`, so allow for others in your queries. Each survey instance has a unique `appearance_id` that links all the events emitted for it. To measure shown versus answered, join `"appeared"` events to `"responded"` events on `appearance_id` and count how many have a match.